Plain-language summaries are the selling point of a consumer app that explains gym and phone contracts with Claude through the Claude API. Its reference summaries were written by lawyers in formal language, so the developer's word-matching script gives poor marks to summaries that say the same thing more simply.

Contextual embedding similarity suits this test. An embedding is a vector representation of a text, and the metric works in two steps:

1. Create embeddings of both the generated summary and the reference summary.
2. Calculate the similarity between the two vectors, often with cosine similarity.

A higher score indicates that the generated summary captures the semantic meaning and context of the reference, even if the exact wording differs. It can sit in the prompt's empirical evaluation next to ROUGE and BLEU, which measure overlap and n-gram matches with the reference text.